**Q: Anthropic's second retail search found candidates that were 10% to 14% cheaper. Why throw those away?**

They missed both thresholds. That search, run with the Claude API skill's `hillclimb` command on tau2-bench retail, began from Claude Sonnet 5 at the default effort with caching on: $0.062 USD a task and 79.5% on the 57 held-out tasks. A cost candidate had to save 15% and stay at or above a floor of 45 of 57 (78.9%). The candidates were `low` effort, two prompt edits, and both together. Each scored 77.2%, under the floor, and their savings of 10% to 14% fell short of the cost gate. After about 19 evaluation runs and $120 USD, the search kept nothing.